Response times fell by over 40%, with high accuracy maintained, after the South Korean company Law&Company made improvements to its AI legal assistant. Anthropic's case study attributes the reduction to those improvements as a group and names one of them, the adoption of Claude 3.5 Sonnet. The assistant that gained the faster responses is SuperLawyer.